`claude mcp list` checks Claude Code's connection to an MCP server. A working connection to a Streamable HTTP server looks like this:

```plaintext
rooms-http: http://localhost:8000/mcp (HTTP) - ✔ Connected
```

When the URL lacks its path, which is `/mcp` by default in the MCP Python SDK, the command shows "✘ Failed to connect — MCP endpoint not found" and says to check the URL in your MCP config. After the check reports Connected, you can start Claude Code and use the server.